**Q: How does a `/tabular-review` run in the corporate-legal plugin end? Does Claude decide what happens next?**

The lawyer decides. The `/tabular-review` skill in the anthropics/claude-for-legal repository closes with a next-steps decision tree, following `## Outputs` in the plugin's CLAUDE.md, and Claude customizes the options to whatever the review just produced. There are five default branches: draft the X, escalate, get more facts, watch and wait, or something else. The skill describes these as a starting point rather than a lock-in, so Claude can adapt them to the run. In the skill's words, "The tree is the output; the lawyer picks."